**What happens to a file after my server denies it?**

*If my security server rejects a claude.ai upload, does Anthropic keep a copy somewhere, maybe quarantined? And what does an approval change?*

With file checks (beta, part of Inference hooks for Claude Enterprise) and verdicts enforced, a `deny` from your AI security server means that upload is refused. Anthropic doesn't store the file and doesn't pass that upload to Claude. An `allow` lets the file proceed as usual. The deny applies to that specific upload: if the app separately read a plain text or code file and sent its text with the message, denying the uploaded copy might not stop that text.